**Q: Checking something about Anthropic's litigation-legal plugin: if I turn down the offer from `/demand-draft` to create a matter, the demand stays out of the matter log and lives only with the demand letters. Right?**

Yes. When you decline the matter-creation offer, the record stays only in `~/.claude/plugins/config/claude-for-legal/litigation-legal/demand-letters/`, and no tracked matter is created. The skill, from the claude-for-legal GitHub repository, also tells Claude to update the intake, the file of demand details that the letter was drafted from, to:

```
status: drafted
```

That status changes to `sent` later, when you confirm that the letter has gone out. The move to `sent` depends on your confirmation.